`waypoints/protocol_complete.md` is the final deliverable of the full workflow in the clinical-trial-protocol-skill, part of the anthropics/life-sciences repository. It is a markdown file holding the complete clinical trial protocol. Step 5 produces it by concatenating all the section files that earlier steps wrote, and the skill's Final Summary gives the user its location.